**Remembering whether Claude has replied since the last results**

A Python loop for Claude async tools on the Messages API has to know if its newest results message is still the end of the history. Anthropic's example answers that with a dict keyed by `tool_use_id`. An empty dict means the next results start a new `user` message, and it is cleared each time a non-empty response is stored. A populated dict makes `add_results` pop the final message and rebuild it from the dict's values. The dict is `last_results: dict[str, ToolResultBlockParam]`.

```python
if last_results:
    messages.pop()
for result in results:
    last_results[result["tool_use_id"]] = result
messages.append({"role": "user", "content": list(last_results.values())})
```